**The Adaption plugin for Claude: an overview**

Adaption is a plugin listed in the Claude marketplace. It connects Claude to a user's Adaption account so that two kinds of work can happen inside a conversation: preparing training data and fine-tuning models. Fine-tuning means training an existing model, called the base model, further on a chosen dataset. The plugin spans the path from data to training. A user can import, adapt, augment, translate and generate data, and then launch training runs and monitor them.

Access comes first. The user signs in with an Adaption account through OAuth, a standard for delegated sign-in, and selects which organization Claude is allowed to access. No API key is needed.

Data enters from one of three places: Hugging Face, Kaggle or Google Sheets. An imported dataset can be adapted with Adaption's processing pipeline, and the user can review quality evaluations.

Several operations extend or reshape a dataset. Augmentation adds synthetic rows, which may be domain rows or general rows. Translation and localization prepare rows for other languages and countries. Datasets that are compatible with one another can be combined, and the plugin provides export links.

On the training side, the user can browse the available base models and request recommended hyperparameters, the settings that govern training, for a particular dataset. Training jobs are called AutoScientist runs. The plugin launches these runs and lets the user follow their progress from the same conversation.